**Subscribing only to remote participants as they arrive**

When new participants enter a Zoom Video SDK session on Windows, the application should show their video without treating the local user as a remote one. The Zoom plugin's `video-sdk/windows` skill says the current user must always be left out of remote subscriptions. The local user is obtained first, and each entry in the incoming list is compared against it:

```cpp
IZoomVideoSDKUser* myself = sdk->getSessionInfo()->getMyself();
IZoomVideoSDKUser* user = userList->GetItem(i);
if (user != myself) {
    SubscribeToUser(user);
}
```

`SubscribeToUser` is an application helper, and the loop index `i` runs below `userList->GetCount()`. This logic belongs in the callback `onUserJoin(IZoomVideoSDKUserHelper*, IVideoSDKVector<IZoomVideoSDKUser*>* userList)`.